break-trace, a skill in Anthropic's GL Reconciler plugin (`anthropics/financial-services`), has Claude write the root cause of a reconciliation break as a single sentence with a fixed form:

```
⟨side⟩ ⟨did what⟩ because ⟨reason⟩
```

A break here is a mismatch between the general ledger (GL) and a subledger. The sentence names the side involved, says what that side did, and gives the reason for the mismatch.